An intern ran the test for Grace, the file got written, and yet the log entry she expected never appeared. Grace leads infrastructure at a small robotics firm that uses a Claude Code self-hosted environment, where cloud sessions run on the firm's own runners (public beta on Team and Enterprise plans).

The missing entry is `auto mode server check`, which reports whether auto mode's server-side classifier review reached a session. Its absence makes the test inconclusive, and the first check is the session itself. Grace confirms that the session ran the command in auto mode, which means **Auto** was selected in the mode dropdown at claude.ai/code, and that it ran on Claude Code v2.1.341 or later. The test requires that version on the runner too. If both hold, she moves on to the proxy or gateway, the wrapper script, and the runner's warnings.